A developer on Claude Platform on AWS who wants Claude to pace an agentic loop against an advisory token allowance can pick among eleven models. Five are Opus versions (Claude Opus 4.7, 4.8, 5, 5.5 and 5.6), three are Fable versions (Claude Fable 5, 5.1 and 5.2), two are Sonnet versions (Claude Sonnet 5.5 and 5.6), and one is Claude Haiku 5.5. The Mythos family is absent from the list for this Messages API beta, which is named task budgets.